**Resuming a saved session after an SSH or WSL deletion**

Resuming a saved session, where it is available in Claude Desktop on third-party (3P), lets a user start a new session from a Claude Code transcript that is still on the host. It matters after the app deletes an idle SSH or WSL Code session under `codeSessionRetentionIncludeSshAndWsl` (version 18.19841.0 or later). The app then copies the conversation back to the user's device. If the SSH host or the WSL distribution no longer has the transcript, the conversation is gone.